**Live artifacts in Claude Cowork after the move to standard artifacts**

Live artifacts are the earlier kind of artifact that Claude Cowork made before it moved to standard artifacts, which are the same artifacts available elsewhere in Claude. Existing ones survive the change. Anthropic's claude.com changelog says that live artifacts made before August 19 "stay in the Artifacts view and keep working."